**Q: `Model.SOMETHING` won't compile for the Claude model that just came out. I take it the Java SDK doesn't support that model yet?**

A missing constant doesn't block you. The typed `Model.*` constants in the Anthropic Java SDK lag behind model launches, so a new model can be callable before its constant exists. `MessageCreateParams.builder()` has a `.model(String)` overload, and it works for every model id:

```java
MessageCreateParams params = MessageCreateParams.builder()
    .model("claude-opus-5-6")
    .maxTokens(16000L)
    .addUserMessage("What is the capital of France?")
    .build();
```

Replace the constant with the model's id in quotes, as with `"claude-opus-5-6"` above, and send the request through `client.messages().create(params)` as usual. The rest of the builder chain stays the same.